Blocking a session's exit and feeding the prompt back for another pass is done with three JSON keys. `"decision"` is set to `"block"`, `"reason"` is set to the prompt text read from the markdown body of `.claude/ralph-loop.local.md`, and `"systemMessage"` is set to "🔄 Ralph iteration $NEXT_ITERATION". The object is assembled with `jq -n`, passing the prompt and message in through `--arg prompt` and `--arg msg`. It is the output that `hooks/stop-hook.sh`, in the ralph-loop plugin for Claude Code, emits when the loop is to keep running.